**Web search results missing from a local session's tool result**

*I'm reviewing a local session through the Claude Compliance API. Claude clearly searched the web, but the result is a bracketed note about non-text items. Is the search lost entirely?*

Only the non-text output is absent. In local session transcripts for Claude Enterprise organizations, non-text items inside a tool result, such as web search results or output from the code execution tool, collapse into a single entry reading `[N non-text item(s) not shown]`. The `tool_result` block then has `truncated` set to `true`.

The request side survives. The matching tool call is still in the transcript, and its `input` contains the search query or the code. Match the result's `tool_use_id` to the `id` of the `tool_use` block to see what was requested.